Grouped by function, the eight tools of `agent_toolset_20260401` in Claude Managed Agents fall into four areas. For the shell, `bash` executes commands in a shell session. For local files, `read` opens them, `write` creates them on the filesystem and `edit` performs string replacement. For local search, `glob` does fast file pattern matching and `grep` does text search with regex patterns. For the web, `web_fetch` retrieves content from a URL and `web_search` looks for information.